**Finding last week's conversation on a Claude Team plan**

Priya manages marketing at a small furniture company that uses Claude on a Team plan. After each session she pastes the whole exchange into a word processor file, because she assumes it disappears once she closes the window. Her folder of copies has become hard to keep up with.

She does not need those copies just to reread earlier work. On Claude Team and Enterprise plans, prompts and conversations are maintained in the product so that users can see their conversation history there. The campaign ideas she worked through with Claude last week are part of that history, covering both what she typed and the conversation around it.

If Priya wants a chat gone from that view, she can delete it. Deleting removes the chat from her visible history, although Anthropic also retains data in its backend systems.